A warehouse robotics planner runs on Claude Sonnet 5.5 with the thinking type `between_tools`. To keep things uniform, the developer wants to put the same type on the backup model's settings.

Server-side fallback, the beta Claude API feature (header `server-side-fallback-2026-07-01`) that retries safety-classifier refusals, doesn't allow that. The `thinking` value on a `fallbacks` entry can't use the type `between_tools`, so the developer keeps it on the main request and off the entry.

When such a Claude Sonnet 5.5 request falls back to Claude Sonnet 5, the attempt runs with this setting:

```json
{ "thinking": { "type": "disabled" } }
```

Claude Sonnet 5 then returns no thinking text, so any planner code that logs or displays thinking must tolerate its absence.